"Could Claude send our restock queries down some other company's link?" The question comes from an engineer at a vending-machine operator who was about to write extra checks of his own around Claude's route to the internal telemetry server.

That route is an MCP tunnel on Claude Platform, a research preview that connects a workspace to private Model Context Protocol (MCP) servers. Its shared responsibility model assigns three jobs to Anthropic:

- tunnel access control;
- validating the organization's CA certificate before connecting to its proxy;
- ensuring that Claude sends requests only to tunnels owned by the organization.

The third item answers his question. The list is short, and the operator keeps its own side: securing tunnel tokens and TLS private keys, renewing the server certificate, configuring OAuth on each MCP server, and restricting network access for the proxy and MCP servers.